**Same agent, two outcomes: the existing session is fine and a fresh one fails**

One Claude Managed Agents (beta) agent can have an existing session that is untouched while each attempt to open another returns a 400 error. One cause is in the agent's custom tools, the user-defined tools your code executes. New sessions are checked against the agent as it stands after any overrides, and sessions that already exist aren't affected by the rule. The thing to look for is an existing custom tool whose name starts with `ant__`.